Some header values in a cURL call to the Claude API can be copied unchanged from one request to the next. There are two such literals, `application/json` and `2026-10-21`, and both sit in required headers. The first describes the body format and is sent as `Content-Type`. The second is the API version and is sent as `anthropic-version`. A request needs the developer's key in `x-api-key` as well, but that value is specific to the caller and not a fixed string.